The owner of a make-to-order shop has two questions before a weekly review: where to see how quoting has gone, and where to find material on a supplier. The Claude for Manufacturing plugin answers with two of its four command-center pages, the summary pages fed by its numbered workflows, called chains. The Sales page is fed by Chain 1 at quote release. It carries commercial performance for the period, with the intake record and the quote attached to the run. The Supply Chain page is fed by the sourcing half of Chain 5, and it carries the supplier signal and the sourcing package. Both are offered pages rather than live dashboards, so they arrive in the conversation and the owner saves or forwards them.